An IT administrator at a design agency runs an older sign-in server that staff use to connect AI tools over the Model Context Protocol (MCP). He hears that updated clients may reject logins lacking a value that names the server, and his server neither sends it nor claims to.

That value is `iss`, the issuer parameter from SEP-2468, a Final MCP proposal created 2026-03-25. The rejection of flows missing `iss` concerns servers that advertise `authorization_response_iss_parameter_supported: true` in their metadata. A server that does not advertise it is unaffected by that change.

Two cautions remain. If his server starts sending `iss`, clients compare it with the expected issuer and reject a mismatch even without the advertisement. Including `iss` is also a SHOULD for MCP authorization servers, which future SEPs may raise to a MUST, so the current MCP specification is where he should confirm today's rule.